**A big tool catalog and a small job**

A Model Context Protocol (MCP) server may expose far more tools than an agent's job requires. Claude Managed Agents (beta) lets you name the few that matter and leave the others disabled. The same arrangement covers tools that the server operator adds later: they are not on your list, so they remain off pending your review. It is set up on the `mcp_toolset` by enabling tools individually in `configs` and setting `default_config.enabled` to `false`.